`POST /v1/messages/count_tokens` is the Token Count endpoint of the Claude API, which counts the tokens in a Message without creating it. Its return value is a `MessageTokensCount` object with a single field, `input_tokens`. That field is a number: the total tokens across the provided list of messages, the system prompt and the tools. A successful response, with HTTP status 200, looks like this:

```json
{
  "input_tokens": 2095
}
```